A config file at a construction-bid assistant holds three opaque strings for one client, and the engineer who saved them labeled none. The company offers Claude on Amazon Bedrock, and a new hire must work out which string identifies the client to Anthropic.

The strings come from onboarding an end customer to Enterprise Frontier Safeguards (EFS), which keeps retained prompts and responses in storage the customer controls. Each prefix names the kind of Anthropic object:

| Prefix | Object |
| --- | --- |
| `elst_` | An eligibility list, which the platform cites when attesting that the customer is on it |
| `uprof_` | A user profile, which identifies the end customer to Anthropic |
| `bewo_` | The ID in a successful response when a Bedrock project is linked to a user profile |

The new hire wants the `uprof_` value. The `bewo_` value shows that the link request succeeded.